**I'm new to Claude Code Action and want to know the overall shape of its Markdown run report. Am I right that it starts with a note about tools and finishes with a summary and cost?**

Yes, that matches the "Claude Code Report" layout in the test fixture `test/fixtures/sample-turns-expected-output.md` from the anthropics/claude-code-action repository. The report opens with a `## Claude Code Report` heading, followed by a "🚀 System Initialization" section that says how many tools were loaded. Each turn comes next, separated from the others by a horizontal rule (`---`). Last is a "✅ Final Result" section with a short summary and a line giving cost and duration. With the turns omitted, the fixture's frame looks like this, using its sample values:

```markdown
## Claude Code Report

## 🚀 System Initialization

**Available Tools:** 8 tools loaded

---

## ✅ Final Result

Successfully removed debug print statement from file and added review comment to document the change.

**Cost:** $0.0347 | **Duration:** 18.8s
```